# Why a push-only hook fired on an unrelated command

Aiko, a mobile developer, set up a Claude Code hook meant to react only when Claude pushes code. Its handler has `"if": "Bash(git push *)"`. She was puzzled when it ran for `echo $(date)`, a command with no git in it at all.

This is expected behavior. The `if` field filters hooks by tool name and arguments using permission rule syntax, and a pattern that spells out more than the command name runs the hook anyway when the Bash command contains `$()`, backticks or `$VAR`. `Bash(git push *)` names a command plus an argument, so it fires on `echo $(date)`. The shorter `Bash(git *)` would not fire there, because none of the subcommands match `git *`.

Aiko's script can confirm what it received by reading the event JSON on stdin, for example with `jq -r '.tool_input.command'`.